Once the Anthropic SDK's client-side helpers have turned Model Context Protocol (MCP) tools into Claude API tools, something has to execute them. That work goes to the SDK's tool runner, found under beta messages. Go creates it with `client.Beta.Messages.NewToolRunner()` and C# with `client.Beta.Messages.ToolRunner()`. PHP calls `$client->beta->messages->toolRunner()`, Java calls `client.beta().messages().toolRunner()`, and TypeScript calls `client.beta.messages.toolRunner()`. The Python method is `client.beta.messages.tool_runner()`.